**One service of ours opened a Claude Managed Agents stream with previews on. A second service reads the same session and gets no deltas. Isn't this a session setting?**

No, the opt-in belongs to the stream connection. Previews, the beta feature that delivers `event_start` and `event_delta` events ahead of the buffered event, are sent only on connections that ask for them. Your second service has to pass `event_deltas[]` on its own request, repeating the parameter for each event type it wants:

```text
GET /v1/sessions/{session_id}/events/stream?event_deltas%5B%5D=agent.message&event_deltas%5B%5D=agent.thinking
```

Two values are accepted: `agent.message` and `agent.thinking`. Anything else gets a 400 error, and so does a request with more than 100 values. The `%5B%5D` above is `[]` percent-encoded. If you use literal brackets in a shell, quote the URL.